Creating Zoom Docs, retrieving them, and running Markdown-based document workflows all have a dedicated MCP server in the Zoom Plugin for Claude, the partner-built plugin in Anthropic's knowledge-work-plugins repository. That server is reached at `https://mcp.zoom.us/mcp/docs/streamable`, and the plugin lists it under the connector name `zoom-docs-mcp`.